`aws-external-anthropic:ArchiveWorkspace` controls the only way to retire a workspace on Claude Platform on AWS, because workspaces can be archived but never hard-deleted. Its route is `POST /v1/organizations/workspaces/{id}/archive`. A deny on `aws-external-anthropic:Delete*` does not block this action. To shut off every write route under `/v1/organizations/workspaces`, an IAM policy denies three actions:

```text
aws-external-anthropic:CreateWorkspace
aws-external-anthropic:UpdateWorkspace
aws-external-anthropic:ArchiveWorkspace
```